Picture a Claude Enterprise user who starts a task in a chat and then moves to an unlisted network. Claude can carry on with it for as long as 24 hours, though opening or controlling the chat is now impossible for that user. Their cloud scheduled tasks, whether in Cowork, the unified Claude experience, or Claude Code, go on launching runs by schedule or GitHub event with no time limit, and the Claude apps won't let the user open or edit them from there. These are limitations of the Claude Enterprise IP allowlist, a beta feature that restricts access by IP range.